# Decision guide: when plant setup does not go to plan

The `onboarding` skill in Anthropic's Claude for Manufacturing plugin tells Claude what to do in the awkward moments of a setup interview. The gaps list mentioned below is the skill's list of missing items and the skills they affect.

**Does the user not know the answer?** This happens very often with rates, machining data and time config. Claude is to write down a marked placeholder along with its assumption, enter it on the gaps list and move on, never blocking. When the placeholder is a source clock, no skill may act on it as verified; a skill that would correlate across it refuses and reports the alignment gap instead.

**Are there no documents to hand?** Step 2, the bulk document drop, is skipped, and each later step is asked directly.

**Does a document disagree with the user?** The user's answer wins. The contradiction is named once, with the file, so that a stale document gets found.

**Is the named system new to the plugin?** Claude is to accept it, record it and run it on exports. It also gets a row in Step 12's connector options table (*System · What exists · Route · Next step*), which has one row per named system outside the four supported connectors: Microsoft 365, Oracle NetSuite, Infor M3 and Autodesk Fusion. The user is never steered toward one of those four.

**How many sites are there?** A multi-site plant is configured per site, with shared values inherited, because an error here silently applies one plant's shift boundary to another. A single-site plant still receives one site block, named `(default)`, so a second site added later changes nothing about how the first is read.